**Q: I thought the Subframe plugin for Claude could only create and edit things, and had no way to delete my design work. Is that so?**

No, the Subframe plugin includes deletion tools for its design objects. Eight of them are listed:

- `delete_canvas`
- `delete_component`
- `delete_design_document`
- `delete_folder`
- `delete_page`
- `delete_project`
- `delete_snippet`
- `delete_theme`

The list covers design documents, which record your design decisions, and themes, which hold design tokens, as well as pages and whole projects. Subframe also has separate deletion tools for assets: `delete_fonts`, `delete_icons` and `delete_images`.